**`gcloud auth application-default print-access-token` for batch results**

`gcloud auth application-default print-access-token` produces the bearer token in the example request for Claude Message Batch results on Google Cloud (Anthropic managed). The shell runs the command through `$(...)` substitution and inserts its output into the `Authorization` header of the request to `claude.googleapis.com`:

```bash
-H "Authorization: Bearer $(gcloud auth application-default print-access-token)"
```

The request is Retrieve Message Batch results, which streams a batch's output as a `.jsonl` file.